"How long do we have?" asks Ingrid, an engineering manager planning her roadmap. Her team's MCP (Model Context Protocol) client obtains its OAuth client IDs automatically at connection time, and she has heard this method is being phased out.

The method is Dynamic Client Registration, which MCP deprecated as of protocol version `2026-07-28`. Under the MCP feature lifecycle policy, it stays in the specification for at least twelve months after that revision's release before it becomes eligible for removal. Twelve months is a minimum, and what follows it is eligibility for removal rather than a scheduled removal.

Ingrid can therefore plan the migration instead of rushing it. The replacement is Client ID Metadata Documents, where the client ID is an HTTPS URL pointing to a JSON document of client metadata. New implementations should use that mechanism, while Dynamic Client Registration continues to cover authorization servers that do not support it.